**Does good AI governance mean a human has to check every single output?**

No, not in the framework described in Anthropic's Enterprise AI Transformation Guide. The relevant component is quality standards, which specify review requirements and accuracy thresholds. Their role is to define when AI outputs require human verification and when they can proceed autonomously, so the guide allows for both cases and has the organization's standards draw the line. Separately, the guide lists making employment decisions without human oversight among the problematic uses that an organization's usage guidelines should explicitly prohibit.